`create_sdk_mcp_server` bundles `@tool`-decorated async functions into a server in the Python Claude Agent SDK code of anthropics/agent-sdk-workshop, a repo of hands-on workshop materials. The call is given a `name` and a `tools` list, and the result is assigned to a variable:

```python
my_server = create_sdk_mcp_server(name="...", tools=[...])
```

In the workshop this call is the middle step of adding a tool category in `02-breakouts/_shared/tool_library.py`. It follows the function definitions and precedes the addition to the `TOOL_CATALOG` dict.